For Infrastructure as Code development, commonly shortened to IaC, the Claude plugin marketplace on claude.com carries an entry that promises advanced capabilities for automation and for interaction. The listing attributes these capabilities to an integration with the Terraform ecosystem, which it calls seamless. The component that supplies that integration, according to the listing, is the Terraform MCP Server, and the plugin appears in the marketplace under the name Terraform.